The permission policy `type` in Claude Managed Agents (beta) takes one of three values. Under `auto`, the server determines for each call whether to allow it, deny it, or ask you. Under `always_ask`, every call waits until you approve it. Under `always_allow`, calls run with no check at all. A policy is written as a small object, as in this Python fragment:

```python
"permission_policy": {"type": "auto"}
```